**Environment variables for a webhook-triggered self-hosted worker (Claude Managed Agents, Python)**

*Which secrets does the webhook handler host need?*

Three values. For self-hosted Managed Agents workers (beta), the host needs the environment ID in `ANTHROPIC_ENVIRONMENT_ID`, the environment key in `ANTHROPIC_ENVIRONMENT_KEY`, and the webhook signing key in `ANTHROPIC_WEBHOOK_SIGNING_KEY`. The signing key begins with `whsec_`, and the handler uses it to verify incoming payloads.

```bash
export ANTHROPIC_WEBHOOK_SIGNING_KEY="whsec_..."
```

The environment key has a different job: it authenticates the client. In Python, pass it as `auth_token`:

```python
import os
import anthropic

environment_key = os.environ["ANTHROPIC_ENVIRONMENT_KEY"]
environment_id = os.environ["ANTHROPIC_ENVIRONMENT_ID"]
client = anthropic.AsyncAnthropic(auth_token=environment_key)
```